How does an agent choose its next step after running a script from an Agent Skill's `scripts/` directory? It looks at what the script printed. A handful of design decisions therefore have a large effect on how usable the script is for the agent, among them clear error messages, concise usage text and output in a parseable format. The two streams the agent reads are the script's standard output (stdout) and standard error (stderr).